A terminal tool explains SQL queries and prints Claude's answer as it arrives. When the API reports overload partway through, the user gets a traceback glued to half a sentence. The developer wants a clean notice for that case, while unexpected errors still surface.

The Claude API Python SDK, in its latest version, raises any error event sent inside a stream as `anthropic.APIStatusError`. The handler picks out the case by `e.type`:

```python
client = anthropic.Anthropic()

try:
    with client.messages.stream(
        model="claude-opus-5-6",
        max_tokens=1024,
        messages=[{"role": "user", "content": "Explain a LEFT JOIN"}],
    ) as stream:
        for text in stream.text_stream:
            print(text, end="", flush=True)
except anthropic.APIStatusError as e:
    if e.type == "overloaded_error":
        print("\nOverloaded:", e.api_message)
    else:
        raise
```

The `try` encloses the whole `with` block, including the reading loop. `e.api_message` supplies the API's `error.message`, and `else: raise` passes every other error upward.